# Study summary: extending Claude Code and Cowork on a HIPAA-ready Enterprise plan

Whether an add-on can handle protected health information (PHI) depends first on the state of the Claude Enterprise organization.

**State one: HIPAA enabled, HIPAA configuration not applied.** Members keep access to Claude Code and Cowork where an Owner has turned them on, so being able to open a product says nothing about coverage. The Business Associate Agreement (BAA) does not cover Cowork in this state. It covers Claude Code in the terminal and the Code tab only through zero data retention (ZDR) for Claude Code, which is for qualified accounts only.

**State two: HIPAA configuration applied.** Claude Code (local mode) and Cowork (local mode), which run on a member's computer, come under the BAA. The add-ons below do not, even after an Owner enables them, and PHI must stay out of all of them.

- *Connectors* (Google Drive, Gmail, Google Calendar, custom connectors) and the built-in GitHub integration start off. An Owner enables each in **Organization settings > Connectors**.
- *Desktop extensions* work only after each is added to the **Desktop extension allowlist** on that page.
- *Claude in Chrome* has its own page, **Organization settings > Claude in Chrome**.
- *Local MCP servers*, configured by members on their own computers, start on. Managed settings or the Claude Desktop policy can disable them.
- *Skills that ship with Claude Code, skills in a member's Claude account, and the organization plugin marketplace* depend on **Skills**, in the "Policy" tab of **Organization settings > Plugins & skills**.

Claude's suggestions follow two rules in state two. Suggestions of skills and plugins appear once **Skills** is on and are not covered, whereas suggestions of connectors to add are not available.